On an attach request, `grant_required` arrives with a message saying the workspace isn't approved to use External Storage, the Admin API's name for customer-owned storage under Enterprise Frontier Safeguards (EFS, beta). First confirm that an Organization Admin has accepted the EFS and Enterprise Data Controls terms. Next, ask your Anthropic account team to get the workspace approved, and send the request again. A fresh approval can take a short while to reach the API, so the code may still appear at first. Resend, and go back to the account team if it doesn't stop.